**How long can a plain Claude API request from Java wait?**

A call such as `client.messages().create(params)` that does not stream its response gets 10 minutes before it times out, provided no custom limit was configured. That figure is the default timeout for non-streaming requests in the Anthropic Java SDK. Timeouts are also among the errors that the SDK retries automatically. For requests expected to run long, streaming is the approach to consider.